A generalist at a small fund has a software vendor, a store chain and a machinery maker all reporting in the same week, and one checklist does not fit all three. The `earnings-preview` skill in Anthropic's anthropics/financial-services repository addresses this by giving Claude operational metrics that are specific to each sector.

For Tech/SaaS, the skill lists ARR (annual recurring revenue), net retention, RPO (remaining performance obligations) and customer count. For Retail, it lists same-store sales, traffic and basket size. For Industrials, it lists backlog, book-to-bill and price vs. volume.

These belong to the second step of the workflow, the Key Metrics Framework, where Claude builds a "what to watch" list specific to the company ahead of its quarterly report. They sit alongside the financial metrics, such as revenue and EPS vs. consensus, margins, free cash flow and forward guidance.